`sandbox` is the Compose service under which the workers log in the development stack of self-hosted Claude Managed Agents. Workers poll the environment, and tool calls depend on them. When none is polling, the agent replies but its tool call never finishes. Check their log:

```bash
docker compose logs sandbox
```

A worker unable to reach the Docker daemon's socket exits with a message that names `CMA_DOCKER_SOCKET`. Set that variable in `.env` to the socket's path, then run `docker compose up -d` again in the terminal kept for Compose.